An airline crew-scheduling contractor inherited Java setup code that ends after defining an assistant and the place where it runs. Nothing yet starts an actual piece of work, and the developer needs an identifier to log and use afterwards.

The missing step is a session in Claude Managed Agents (beta). A session needs an agent that already exists, and this call names that agent by ID and version, points at the environment, turns on async tools and adds a title:

```java
var session = client.beta().sessions().create(SessionCreateParams.builder()
    .agent(BetaManagedAgentsAgentParams.builder()
        .id(agent.id())
        .version(agent.version())
        .build())
    .environmentId(environment.id())
    .asyncTools(BetaManagedAgentsSessionAsyncToolsEnabledParams.builder().build())
    .title("Quickstart session")
    .build());
System.out.println("Session ID: " + session.id());
```

`session.id()` returns the new session's ID, which is also what `client.beta().sessions().events().send(...)` takes when the first message goes out.